Partway through tricky planting plans, a farm cooperative's agent could use input from another model before it carries on. The developer's draft treats that consultant like any other helper and adds it to the list of agents that receive delegated work.

Claude Managed Agents (beta) calls this role an advisor: a model the agent consults mid-turn. Under the `multiagent_20261001` type, an advisor is not a roster entry and does not go in `subagents.predefined_agents`. It has its own `advisor` member in the block. In Python, with `advisor_model` holding the chosen model:

```python
multiagent={
    "type": "multiagent_20261001",
    "subagents": {"type": "enabled", "predefined_agents": [soil_analyst.id]},
    "advisor": {"type": "enabled", "model": advisor_model},
}
```

The roster keeps only the workers, here the soil analyst. An agent moving off the older `coordinator` type has its advisor entry rewritten as this member. On Amazon Bedrock, advisor models are not available and `multiagent` takes only the `coordinator` type.